Not every failure that auto-pauses a scheduled Claude Managed Agents deployment (beta API) is recognized as a specific kind of error. An unrecognized failure falls back to `unknown_error` in the deployment's `paused_reason.error.type`, which corresponds to a failed run carrying the same `error.type`. A disabled organization, by contrast, has its own specific value: when the organization that the deployment belongs to is disabled, the pause reason reads `organization_disabled_error`.